**Q: I'm building an internal dashboard in Go and want activity data for our organization. Does Anthropic's Go library cover analytics, or do I need to hand-roll HTTP calls?**

The Anthropic Go SDK (anthropic-sdk-go) covers it. Organization analytics are grouped under `client.Organization.Analytics`, and seven resources there each offer a `List` method: `Summaries`, `Users`, `Apps.Chat.Projects`, `Connectors`, `Plugins`, `Skills` and `Artifacts`. All seven follow one pattern. You pass a `context.Context` and that resource's own params struct, the SDK sends a GET request to a path under `/v1/organizations/analytics/`, and you get back two values: a `*pagination.PageCursor[...]` page typed for the resource, and an `error`.

```go
// query is an anthropic.OrganizationAnalyticsUserListParams
page, err := client.Organization.Analytics.Users.List(ctx, query)
```